# Decision guide: a Claude model rejected `thinking: {"type": "disabled"}`

Several Claude models refuse to have thinking disabled on the Claude API. The message text tells you which case applies, and your reason for disabling thinking determines the remedy.

## Which message came back?

| Wording in the error | Model | Action |
|---|---|---|
| `Use "thinking.type.adaptive" and to minimize thinking, set "output_config.effort" to "low".` | A model with thinking always on | Omit `thinking` to get adaptive thinking |
| `Thinking defaults to adaptive mode when not specified; use "thinking.type.enabled" with "budget_tokens" for extended thinking.` | Claude Mythos Preview | Omit `thinking`, as on other always-on models |
| `send "thinking": {"type": "between_tools"} instead of {"type": "disabled"}` | Claude Sonnet 5.5 | Switch to `between_tools` at `high` effort or below |

The first two messages both open with `"thinking.type.disabled" is not supported for this model.` In the C# and Go SDKs, the field to omit is spelled `Thinking`.

## What was the goal?

**Lower cost or latency on an always-on model.** Thinking can't be switched off there, so reduce the effort level in `output_config.effort`. The value `low` minimizes thinking. This applies to Claude Mythos Preview as well.

**Hiding the thinking text.** Always-on models leave it out by default, so disabling thinking is unnecessary for that purpose.

**Extended thinking with a token budget.** Among always-on models, Claude Mythos Preview alone accepts `"enabled"` with `budget_tokens`.

**An answer with no thinking beforehand on Claude Sonnet 5.5.** The `between_tools` type does this. Claude Sonnet 5.5 then responds without up-front thinking, and the brief updates it writes between tool calls arrive as thinking blocks.